**Q: Claude Sonnet 5.6 rejected my MCP server's name. Is renaming it in `mcp_servers` enough? Some conversations are still in progress.**

That's only one of the places. With the MCP connector, change the name in `mcp_servers` and also in `tools`. For a conversation already underway, update `server_name` on every `mcp_tool_use` block you send back.

Rewriting those blocks edits earlier turns, which Claude Sonnet 5.6 rejects by default. Send the `thinking-binding-controls-2026-08-01` beta header, and use this setting until the conversation finishes:

```json
"thinking": {
  "type": "adaptive",
  "block_binding": { "prefix_mismatch_behavior": "drop_block" }
}
```

With `"drop_block"`, the API discards the failing thinking blocks. Field casing varies by SDK: Java and PHP use `mcpServers` and `serverName`, C# uses `McpServers`, Go uses `MCPServers`, and both C# and Go use `Tools` and `ServerName`.